Two bug tickets arrive for the same dropdown in a furniture-rental company's Claude spend viewer. One says that choosing a region shows nothing. The other says that choosing "unassigned" shows the whole company's bill.

Both come from the project tag filter sent to the Usage and Cost Analytics API (beta header `analytics-usage-cost-2026-08-24`), but the causes differ.

For the empty result, compare the value's case first. Values are case-sensitive, so `emea` doesn't match `EMEA`. Then check the tag key, because a value on a key that the organization hasn't created matches nothing.

For the result with all usage, look at the key. An empty entry on a tag key that the organization hasn't created matches all usage.

The created tag names are listed on the tags page in claude.ai, at `https://claude.ai/admin-settings/tags`, where the developer can verify the key.